**Q: I sign in to Claude for Excel with my Microsoft work account. IT went through my groups, the app assignment, and the config, found nothing wrong, and I still get a 401. I'm stuck!**

Your sign-in may need a manual refresh. With Microsoft Entra ID sign-in on a third-party platform, the Claude for M365 add-in renews the sign-in silently, and it might no longer be able to. Since the checks came back clean and the error continues, do this:

1. Log out of the add-in.
2. Select Authorize access if it appears.
3. Select Continue on the form for your connection type.

Be aware before step 1 that logging out deletes saved Outlook conversations.